The address `mcp.windsor.ai` is where the Windsor.ai for Local Business plugin connects. That plugin, listed in the Claude marketplace, lets Claude manage the online presence of a local business or of an agency's locations by way of Windsor.ai. The included component that makes the connection to this address is a connector named Windsor Local Business.